**Rollout note for Team and Enterprise owners: Claude Data**

**What is being rolled out.** Claude Data turns plain-language questions about company data into dashboards and other results. Members may know it as Claude Dashboards, its earlier name, and the dashboards they already made continue to work.

**Plans and maturity.** Pro, Max, Ultra, Team, and Enterprise plans include Claude Data. Two features are in beta: certified queries (official queries approved by the data team) and live sharing (organization members see results that run on the sharer's access, even without their own access to the source).

**Defaults by plan.**

| | Team | Enterprise |
|---|---|---|
| Claude Data | On by default | Turns on by default on November 20, 2026, unless an owner has already saved a setting |
| Certified queries (beta) | On by default | Off by default |
| Live sharing (beta) | On by default | Off by default |

Owners manage Claude Data in Organization settings > Artifacts, under **Templates**. The two beta features have their own settings under **Data**.

**What members need before starting.** The data has to be connected before anything is created. It can come from a data warehouse such as Amazon Redshift, BigQuery, ClickHouse, Databricks, or Snowflake, or from another app connected to Claude, such as Salesforce for a dashboard of opportunities.

**What to raise with the data team.** The team can certify queries directly in Claude, or it can use the definitions it already has in dbt, Looker, or Cube through existing MCP connectors. Owners should also know that anyone with write access to a Data artifact can certify.